The person who administers Claude Enterprise for a furniture manufacturer gets two questions in one week. A designer asks whether Claude has to carry details from one chat to the next, and a department head asks whether the company could switch that behavior off for everyone later on.

Both questions concern memory, the Claude app feature that remembers projects and preferences across conversations. For the designer, the answer is that memory is fully optional, and it comes with granular user controls for managing what Claude remembers. For the department head, the answer sits at the organization level: Enterprise admins can choose to disable memory for their organization at any time. The administrator therefore does not have to settle the question once and for all on the first day.